An "A" after a year marks an actual figure and an "E" marks an estimate, a notation applied to all years in an initiation report. It shows up on page 1 in the financial and valuation metrics table, which covers 2-3 historical years and 2 projected years. That first page also has 3-4 bullets of paragraph length, set with ■ and bold headers, plus source lines on every visual. These rules belong to the Quality Control Checklist for Initiation Reports in the initiating-coverage skill of Anthropic's anthropics/financial-services repository.